Property managers use a tool that turns tenant repair requests into work orders through the Claude API. Its developer has an eval and a migration to make, and assumed that a savings hunt should begin with the smallest model and climb.

The model × effort cost walk begins at the other end: low effort on the highest cost-plausible new-generation tier, meaning the strongest tier not screened out by its projected cost. Each cell is one tier at one effort level. If the entry cell clears the pre-registered quality floor, the developer records it as the incumbent with cost c*, drops that tier's higher-effort cells, and steps down one tier. From then on only cells projected under c* are entered. A pass whose margin is inside the eval's noise bar gets a second run before it is promoted.